A computer science student likes to know what parts a piece of software contains before he adds it. He is considering a plugin that animates the area behind his chat in Claude Desktop's Code tab, and he wants to see what it brings along.

The Claude marketplace listing for Backdrop, the BasaltLabs plugin with an open gallery of animated backgrounds for Claude Desktop, answers this under the heading "What's included". It shows a single component, a file named `register.tsx`, and labels its type as Hook. Nothing else appears in that list, so the one hook, `register.tsx`, is the only included component the listing shows for Backdrop. The same page offers an "Add to Claude" button for when he decides to go ahead.